**Should the keys under `routes` be full hostnames? I wrote `echo.abcd1234.tunnel.anthropic.com` as the key in my MCP tunnel proxy config.**

Use only the subdomain as the key. The proxy for MCP tunnels on Claude Platform (research preview) strips the `tunnel_domain` suffix from the incoming hostname, then looks up what remains in `routes`. A request for `echo.abcd1234.tunnel.anthropic.com` is therefore looked up as `echo`. That stripping step is why `tunnel_domain` is a required field in `config/mcp-proxy.yaml`.

```yaml
tunnel_domain: abcd1234.tunnel.anthropic.com
routes:
  echo: http://hello-mcp:9000
```

Write `routes` as a flat map from subdomain to upstream URL, with one `subdomain: URL` pair per line. It is not a list. The same rule holds with or without programmatic access.